A music-school practice planner has a service map in which every outbound API route gets a tooltip. Its developer has added Claude's memory-tidying job to the product and wants the tooltips to show which routes share that job's data-handling terms.

The job is a dream, a research-preview feature of Claude Managed Agents that reorganizes a memory store using past session transcripts. Three endpoints are listed as applicable under its data-handling terms:

- `/v1/agents`
- `/v1/sessions`
- `/v1/environments`

The same tooltip text serves all three. They carry no HIPAA eligibility, a status shared by all Managed Agents sub-features. They also carry no eligibility for zero data retention (ZDR), with one exception for self-hosted Managed Agents under Legacy ZDR. For `/v1/sessions` she can add that sessions are stateful resources whose transcripts persist until deleted.